`clear_thinking`, a context editing setting in the Claude API, interacts with the beta advisor tool, in which an executor model consults a stronger advisor model. Any `keep` value other than `"all"` shifts the transcript quoted to the advisor each turn, producing advisor-side prompt cache misses. The damage is limited to cost, and the quality of the advice does not change. Setting `keep: "all"` preserves the stability of the advisor's cache.